**I'm new to the Model Context Protocol community and curious about the agents work. Who runs that group, and how often does it meet?**

Luca Chang of Amazon Web Services is the Facilitator of the MCP Agents Interest Group, and is @LucaButBoring on GitHub. The group holds a Working Session every week, lasting 30 minutes. Those sessions are for technical discussion, research, and proposal review. Meetings are published at meet.modelcontextprotocol.io, so that is the place to look for the schedule. The group's mission is to make interactions with agent-backed systems interoperable over MCP.